Generic responses from an AI tend to appear when it lacks background on the scientist's work. The remedy has two pieces: learning which information the AI needs to be useful, and arranging for that information to carry over from one session to the next. Claude Academy's beta course AI Fluency for Scientists teaches both under the heading "Give AI the context and goals it needs."